Between the two recent Sonnet versions, only one lets up-front thinking be turned off: Claude Sonnet 5.5, whose effort defaults to `high` on the Claude API and whose knowledge cutoff is June 2026. The other keeps adaptive thinking always on, defaults to `medium` effort, and has knowledge through October 2026; that one is Claude Sonnet 5.6. Base cost and size limits do not decide the choice, because both charge $2 / $10 per million input / output tokens with 1M context and 128K max output.